**Q: Why do the TypeScript streaming examples for Claude keep calling `process.stdout.write()`? Style preference?**

It is the recommended call, and the reason is timing. Streamed output from the Claude API should always be flushed so that it displays immediately, and `process.stdout.write()` is how you do that in TypeScript. Pass it each text delta, meaning each new fragment of the reply, as the Anthropic TypeScript SDK delivers it:

```typescript
const stream = client.messages.stream({
  model: "claude-opus-5-6",
  max_tokens: 64000,
  messages: [{ role: "user", content: "Describe a lighthouse at dusk" }],
});

stream.on("text", (delta) => process.stdout.write(delta));
await stream.finalMessage();
```

The reader of the terminal then sees the reply grow while it is being generated.